A workload that runs non-root with no capabilities, as it does under NVIDIA OpenShell's docker driver, cannot create `/etc/openshell`. On OpenShell 0.1.2 this mattered because `install_static_skills()` writes under `/` of whichever process runs it, and the failure produced no logged error. Testing with a non-root image (user 1000), the openshell-policy project in the anthropics/claude-quickstarts repository looked in the workload container and the supervisor container, and neither held OpenShell's policy advisor guide, `/etc/openshell/skills/policy_advisor.md`.